**I'm new to the Compliance API. Claude ran a script during a chat and the script wrote some scratch files, but I can't find them in the messages response. Where do I download them?**

You can't download them. When a Claude Enterprise chat continues in a session in the cloud, some files stay inside that session, such as the intermediate files a script writes. If Claude doesn't give a file to the user, Get chat messages leaves it out of both the `files` and `generated_files` arrays, and no Compliance API endpoint downloads it.

The work itself does appear in each message's `content`: `tool_use` blocks show a tool's `name` and `input`, and `tool_result` blocks show its output.